**Presenting an AI policy as enabling, not only limiting**

A nonprofit that wants its team to see an AI usage policy as support for responsible use, and not merely as a list of limits on behavior, can get that framing through ordering. What staff are permitted to do with AI tools goes first, and what they may not do follows. For policies drafted with Claude, Claude Academy's "Generate an AI policy" use case names this approach as starting with approved use cases before restrictions.